**Retrieving, changing or archiving a single workspace**

Archiving a workspace through the Claude API takes a `POST` request to `/v1/organizations/workspaces/{workspace_id}/archive`, the endpoint called Archive Workspace. Without the `/archive` suffix, the path serves two other purposes. A `GET` to `/v1/organizations/workspaces/{workspace_id}` retrieves the workspace and is named Get Workspace, while a `POST` to it updates the workspace and is named Update Workspace. All of them sit among the Organization endpoints.